**Q: One of my vault credentials is for MCP OAuth. Does the Anthropic Go SDK have a call to validate it?**

Yes. The beta method `client.Beta.Vaults.Credentials.MCPOAuthValidate` runs the MCP (Model Context Protocol) OAuth validation for a vault credential. Pass a context, the credential's ID and an `anthropic.BetaVaultCredentialMCPOAuthValidateParams` value:

```go
var params anthropic.BetaVaultCredentialMCPOAuthValidateParams // fill in
validation, err := client.Beta.Vaults.Credentials.MCPOAuthValidate(ctx, credentialID, params)
```

The SDK sends POST /v1/vaults/{vault_id}/credentials/{credential_id}/mcp_oauth_validate. The result is a `*anthropic.BetaManagedAgentsCredentialValidation`, a dedicated validation type. It is not the `*anthropic.BetaManagedAgentsCredential` that `Get`, `Update` and `Archive` return. The positional string is the credential ID, not the vault ID.